# Opening older models in Claude Code without changing the row numbers

Older models in Claude Code can be brought into view while the other picker rows keep their numbers. They expand beneath the bottom row of the `/model` picker, which has no number of its own and is labeled "More models". Claude Code 2.1.321 introduced this layout on November 9, 2026.